**Q: Am I right that the USAFacts Government Data Connector exposes four tools to Claude? What are their names?**

You are right. The Claude marketplace listing for the USAFacts Government Data Connector shows four tools:

- `call_source_tool`
- `get_source`
- `get_source_tools`
- `list_sources`

The connector links Claude to government data organized and maintained by USAFacts, drawn from dozens of federal sources like the Census Bureau, BLS and Treasury. The usage instruction in the listing is to start any prompt with "use usafacts" and then ask about a topic such as unemployment, inflation or the national debt.